**Writing a smoke test for the shape of a Claude chat completion**

A smoke test confirms that a client is wired correctly before a longer evaluation starts. When the OpenAI Python SDK calls the Claude API through Anthropic's compatibility layer (a tool for testing and comparing models, not considered production-ready for most use cases), the test should assert only on fields that the layer fills.

```python
import os

from openai import OpenAI

client = OpenAI(
    api_key=os.environ.get("ANTHROPIC_API_KEY"),
    base_url="https://api.anthropic.com/v1/",
)

response = client.chat.completions.create(
    model="claude-opus-5-6",
    messages=[{"role": "user", "content": "Name one primary color."}],
)

assert len(response.choices) == 1
assert response.id and response.model
assert response.choices[0].message.content
print(response.choices[0].finish_reason)
```

1. **Check the count.** The `choices[]` array has a length of 1 in every response, so the first assertion is safe. The single entry carries a fully supported `index` and `finish_reason`.
2. **Check the envelope.** Top-level `id`, `object`, `created` and `model` are all fully supported and can be asserted on.
3. **Check the message.** Inside `choices[].message`, the layer fully supports `role`, `content` and `tool_calls`. This prompt defines no tools, so the test looks at `content`.
4. **Delete assertions on blank fields.** A test carried over from OpenAI may expect a value in `system_fingerprint`, `service_tier` or `logprobs`. All three are always empty here. The same goes for `choices[].message.refusal` and `choices[].message.audio`, which never hold refusal or audio data.

If the key is a personal or service account key scoped to the organization, also send the `anthropic-workspace-id` header on every request, for example as a default header on the client.